A newly hired associate advisor watches a senior colleague prepare for a review with an AI tool and asks whether the software is now the one telling clients what to buy and sell.

It is not. The Claude for Financial Advisors plugin, which runs in Claude Cowork, divides the work explicitly. Claude gathers, organizes, summarizes, compares and presents information. The advisor exercises judgment, makes the recommendation and gives the advice. So Claude may assemble a meeting brief or a comparison table, and the person who reads it decides what it means for the client and what to say. The plugin's listing on the Claude marketplace carries the limit in these words: "For financial professional use only; not investment, legal, or tax advice."